**Repositories still missing after checking app access**

Sometimes the Claude GitHub App is installed, its repository access on GitHub looks right, and the admin panel still lacks the repositories. The next thing to try is opening https://claude.ai/customize/connectors/yours, disconnecting GitHub there, and reconnecting it. Should that fail, Anthropic's Support team can investigate when given both the organization name and the GitHub organization name. These steps troubleshoot Code Review for Claude Code, the pull request reviewer on Team and Enterprise plans.